**The `_wo_version` arguments in `auth.mcp_oauth`**

`access_token_wo_version`, `refresh_token_wo_version` and `client_secret_wo_version` are version companions to the write-only secrets in the `auth.mcp_oauth` block of the Anthropic Terraform provider's `anthropic_beta_vault_credential` resource. Each can be set to any number, and none of them is sent to the API itself. Changing one sends its matching value (`access_token_wo`, `refresh_token_wo` or `client_secret_wo`) to the API in place.

```terraform
mcp_oauth = {
  access_token_wo         = "example_access_token"
  access_token_wo_version = 1
}
```